# Worked example: from a spacewalk recording to interview questions

Suppose you have a recording and want good questions to ask about its subject. The Claude Cookbook notebook "Transcribe an audio file with Deepgram & use Anthropic to prepare interview questions!", dated April 10, 2024, covers this need. You can supply any hosted audio file, or use the sample that Deepgram provides, `https://static.deepgram.com/examples/nasa-spacewalk-interview.wav`.

Deepgram transcribes the audio first, and the result is stored in a JSON file. The final step then picks up that file, takes out the transcript, and sends it to `claude-opus-5-5` using the Anthropic Python SDK.

A system prompt, meaning the instruction text in the request's `system` parameter, defines the kind of output wanted. It requests a series of open-ended, thoughtful questions grounded in the supplied context, here the spacewalk interview. Each one should prompt an insightful and detailed reply that lets the interviewee show knowledge, experience and critical thinking skills.

To see how the prompt's rules apply, compare two illustrative questions. "Did you enjoy the spacewalk?" breaks them, because the prompt says to avoid yes/no questions and questions with obvious answers. "Describe a moment when you had to change your approach, and what you learned from it" fits them, because the prompt favors reflection, self-assessment and the sharing of specific examples or anecdotes.

Once the text of the reply has been joined into one string named `content`, the notebook breaks it at blank lines and prints every part with an additional line break after it:

```python
parts = content.split("\n\n")
for part in parts:
    print(part)
    print("\n")
```

A successful run leaves you with a printed list of interview questions based on the audio file you started with.